For searching IDC material from Claude, two tool names point to searches: `search_search_documents` and `search_search_data_products`. A third, `search_lookup_entities`, refers to looking up entities. Getting a full document and downloading one are named in `search_get_full_document` and `document-download_search_download_document`. The five form the search and document tools of IDC Quanta, the Claude marketplace connector that retrieves IDC content a user is entitled to.